**Design review checklist for an AI agent**

A reviewer can put these checks to an agent design. Each rests on a recommendation in Anthropic's guide "Building effective AI agents."

**Core components**
- Is there an AI model acting as the reasoning engine?
- Does a prompt define the agent's role and capabilities?
- Is there a toolkit of integrations for working with external systems?

The guide lists these three as the core of a single-agent system. Agent Skills, which are modular packages of specialized knowledge, workflows and tool integrations, sit on top and can let one agent handle complex tasks that might otherwise take multiple specialized agents.

**Composition of Skills**
- Is capability split among Skills that invoke each other, or packed into one monolithic implementation?

Skills can cooperate and call other skills as needed. In the guide's illustration, a compliance skill calls a document analysis skill, which itself relies on a specialized extraction skill.

**Room to grow**
- Can a new tool be added without system-wide refactoring?
- Does a change to the central configuration carry better prompting techniques to every agent?

Modular agents can scale organically in these ways, the guide says, particularly when built on frameworks like LangGraph or Mastra.

**Observability**
- Are structured logging, centralized monitoring and distributed tracing in place?
- Can the team inspect prompt chains, model decision paths, retrieval contexts, token consumption and the full reasoning workflow?

The second check matters because AI systems are non-deterministic and reason opaquely, raising problems that traditional application performance monitoring tools weren't designed for. A stack trace alone will not show why a model decided as it did or how context moved through a multi-step reasoning chain.